Smart reports in Claude Enterprise show what an organization's spend is producing, whereas Analytics shows how much each team spends. An admin scopes a report to a team, a date range and the products to include. Claude then reviews a sample of transcripts and breaks the spend down by workstream and output type, at list price. The reports are designed to help with understanding adoption and planning investment, and they are not intended for evaluating individual performance.